**Data handling for eval inputs drawn from production traffic**

Data handling questions arise when the input examples for an eval of a Claude application come from production traffic. Two topics are involved: data retention and PII (personally identifiable information). In that situation the questions are not optional, and their timing matters. They must be asked and settled before any data is pulled. Raising them after the input file has been committed to the repository is too late.